A warehouse team runs an agent that checks stock through a tool implemented in their own code. Their client gathers requests, waits for the session to pause, and then answers them all. In a new session the stock checks sit unanswered while the agent carries on with other work.

That session uses async tools in Claude Managed Agents, enabled at creation with `async_tools={"type": "enabled"}` in the Python SDK, so the agent continues while calls are open. With this setting the status remains `running` as long as anything else can continue. A call that is waiting on the client therefore might never produce a `session.status_idle` event, and the `session.status_idled` webhook might never arrive either. The fix is to change the trigger: handle each call the moment its tool-use event, such as `agent.custom_tool_use`, shows up on the stream. The server accepts answers while the session is still `running`.